A developer at a logistics company writes a Rust service that scripts bucket registration for many workspaces. When the Claude Admin API refuses a request, she prints the error and searches its text for a reason, as a colleague does in Python, but finds no response body.

She is calling the External Storage requests of Enterprise Frontier Safeguards (EFS, in beta). An External Storage is Anthropic's record of a bucket in the customer's own cloud account. In the Python, TypeScript, C#, Go, Java, PHP and Ruby SDKs, a refused call fails with an error whose text holds the whole response body, and `error.details.error_code` is found there.

Rust differs: the error's text doesn't hold the body. She should call `error_code()` on the API error instead. The Rust SDK's Admin API methods are turned on with:

```bash
cargo add anthropic --features admin
```